Reviewing a draft reorder list for a bike shop, Tomás finds two problems: each panel sets its own margin, and one wide parts table makes the whole page slide left and right. The ledger-card layout in the artifact style guide of Anthropic's Small Business plugin, where content sits in bordered panels, addresses both.

Panels stack with `gap`, not margin. The `.page` class is a flex column that supplies the spacing, the width limit and the centering:

```css
.page {
  display: flex;
  flex-direction: column;
  gap: 1.25rem;
  max-width: 840px;
  margin: 0 auto;
  padding: 2rem 1.5rem;
}
```

For the parts table, the guide says wide tables get their own `overflow-x: auto` wrapper so the page never scrolls sideways. Tomás removes the panel margins, leaving the `1.25rem` gap to separate them, and wraps the table.